**What changes when an MCP App targets Claude and another host**

Shipping the same interactive UI to Claude and to another host that supports MCP Apps does not take two codebases, since a single one built with the MCP Apps SDK can serve both. The sandbox origin is an exception to plan for. Hosts do not share a format for it, so the value written for Claude follows Claude's rule and another host's value follows that host's rule. The field that carries it is `ui.domain`, inside the resource's `_meta.ui`.